No dedicated preservation timestamp exists on Claude Platform's Access Transparency events, because preservation records use the same fields as human-access records. The moment Anthropic preserved content is stored in the field that, on an `anthropic_access` event, holds the moment of the human access. When reading a `cmek_preserve` event from the Compliance API Activity Feed, take the preservation time from `accessed_at`, and treat `created_at` as the time Anthropic recorded the event.